`NewToolRunnerStreaming`, a method on `client.Beta.Messages` in the Anthropic Go SDK, takes two arguments and returns the beta streaming tool runner, which streams Claude's messages and runs their tool calls. The first argument is a `[]anthropic.BetaTool`. The second is an `anthropic.BetaToolRunnerParams`, whose `BetaMessageNewParams` field holds the request parameters; this example also sets `MaxIterations` to 5.

```go
runner := client.Beta.Messages.NewToolRunnerStreaming(tools, anthropic.BetaToolRunnerParams{
    BetaMessageNewParams: params,
    MaxIterations:        5,
})
```